**Which of these pass as `console.url` on a self-hosted Claude Managed Agents server?**

```text
https://agents.example.com
https://example.com/agents
http://agents.example.com
http://localhost
```

The first and the last. `console.url` (environment variable `CMA_CONSOLE__URL`) is the address where people open the console on your server, and alert emails link to it. Two rules apply: it must use `https`, and it must have no path.

- `https://agents.example.com` meets both rules.
- `https://example.com/agents` is invalid because `/agents` is a path.
- `http://agents.example.com` is invalid because plain `http` isn't allowed for an ordinary hostname.
- `http://localhost` works, since `localhost` and loopback addresses are the only exception to the `https` rule.

On Docker Compose and Kubernetes, put the value in the settings file as `url` under `console`.